The **Profile linked** confirmation in Anthropic's Verification Portal tells an end customer that their Claude Platform user profile is now linked to their Anthropic organization. It offers two buttons, **View programs** and **View linked accounts**. The customer remains in the portal afterward, where they can see which Anthropic programs are available to their organization and apply for them.